Two beta headers sit in the config file of a warehouse picking assistant. Its developer added one to hide and show declared tools, then another to introduce entirely new tools for seasonal stations, and wonders whether both must stay.

One is enough on Claude Platform's Messages API. The `inline-tools-2026-09-15` header turns on defining a tool inside a system message, a beta feature, and it also covers `tool_addition` and `tool_removal` by reference. `mid-conversation-tool-changes-2026-07-01` can be dropped. In the Python SDK:

```python
response = client.beta.messages.create(
    model="claude-opus-5-6",
    max_tokens=1024,
    betas=["inline-tools-2026-09-15"],
    tools=tools,        # declared once, never edited
    messages=messages,  # includes the appended system messages
)
```

The header is accepted on the Claude API, Claude Platform on AWS, Claude Models on Google Cloud (Anthropic managed) and Microsoft Foundry. Amazon Bedrock and Claude Models on Google Cloud (Google managed) are listed only for the `mid-conversation-tool-changes-2026-07-01` header.